**Q: What do people actually put on a schedule in Claude Cowork? And can a scheduled run reach my Slack and Drive, or is it just a canned prompt?**

It's more than a prompt. Claude's scheduled tasks can use your connected tools, skills, and installed plugins. Common uses include:

- Daily briefings that summarize the last 24 hours of messages, emails, or calendar events from connected apps such as Slack or Gmail
- Weekly reports that pull data from Google Drive, spreadsheets, or connected tools into a formatted summary
- Recurring research that tracks topics, competitors, or industry news
- File organization that periodically sorts, cleans up, or processes files in a folder you choose
- Status updates or standup summaries built from project management tools you've connected